"Where do I even start?" is, in one form or another, the most common question that Anthropic reports getting from teams new to Claude Cowork. The answer that Anthropic says it has found most useful is a step-by-step ladder of adoption in which each rung builds on the previous one. That ladder is the five-level Claude Cowork maturity model in Anthropic's guide "Deploying Claude across your organization."